S&P - Deterministic Retrieval can be used alongside S&P Global - Adaptive Retrieval. Its Claude marketplace listing suggests the pairing for teams that need both structured and flexible data access. Deterministic Retrieval itself is the Kensho-built plugin that provides structured, API-driven access to S&P Global data by means of defined parameters and structured queries.